Twenty-four tools make up the list for one privacy operations plugin in the Claude marketplace. Eight of the names begin with `fetch_`, seven with `get_` and seven with `search_`, and the remaining two are `add_system` and `submit_product_feedback`. Together they range across integrations, cookies and consent, privacy requests and tickets, assessments, inventory and risks. This is the tool set of the DataGrail plugin.